Usage from older models can be picked out of a Claude Console organization's report through the data residency filter. Models that predate Claude Opus 4.6 and Claude Sonnet 4.6, released before February 2026, lack support for the `inference_geo` request parameter, so the report gives them a dedicated value in that dimension. Filtering on it and grouping by model shows their usage on `/v1/organizations/usage_report/messages`, in the legacy Usage and Cost API:

```text
inference_geos[]=not_available&group_by[]=model
```

The value to look for in the results is `"not_available"`.